**Why reminders pile up in a Claude conversation**

Reminders accumulate when each one is sent to the Claude API as an ordinary `role: "system"` message. Nothing ever clears such a message, and the application has to leave it where it is, since deleting it invalidates later thinking on models with preserved thinking. This plain form is the fallback for requests that lack one beta header. The header that allows a reminder to clear itself, through `clear_at: "next_user_message"`, is `mid-conversation-system-clear-at-2026-08-21`.